**The Users page in Claude for Government**

The **Users** page in the Claude for Government organization admin portal lists every person in the organization. It is intended for organization owners, who use it to manage each individual's role, seat tier and usage limits. A **Filters** control at hand on the page narrows the list to a particular role or seat tier, and it can also bring deactivated accounts into view.